`anthropic.ThinkingConfigAdaptiveDisplaySummarized` is the value that opts a Claude API request in to visible thinking text in the Anthropic Go SDK. Thinking is Claude's internal reasoning, returned in `ThinkingBlock` content. The value goes in the `Display` field of `anthropic.ThinkingConfigAdaptiveParam`, the config for adaptive thinking (Claude deciding when and how much to think).

```go
adaptive := anthropic.ThinkingConfigAdaptiveParam{Display: anthropic.ThinkingConfigAdaptiveDisplaySummarized}
thinking := anthropic.ThinkingConfigParamUnion{OfAdaptive: &adaptive}
```

Without this opt-in, display defaults to omitted on Fable 5/5.1/5.2, Mythos 5/5.1/5.2, Opus 4.7+ and Sonnet 5+, and the thinking text comes back empty.